**How do I capture what people type in the meeting chat with Zoom RTMS? I'm working from the Zoom plugin in Anthropic's knowledge-work-plugins repo.**

Register a handler for the `chat` event on `RTMSManager`. The RTMS media types reference in the partner-built Zoom plugin gives this example:

```javascript
RTMSManager.on('chat', ({ text, userName, timestamp }) => {
  console.log(`[Chat] ${userName}: ${text}`);
  saveChatMessage(userName, text);
});
```

The callback destructures three fields: `text` holds the in-meeting chat message, `userName` names the person who sent it, and `timestamp` is also supplied, although this handler doesn't use it. For every message the example does two things. It first prints a console line in the form `[Chat] ${userName}: ${text}`, and it then stores the message by calling `saveChatMessage(userName, text)`.